**Q: Why doesn't the copilot-kit-ag-ui quickstart just spread the tool arguments into its chart components? The parsing layer seems like a lot for a demo.**

A: The quickstart's design notes (anthropics/claude-quickstarts) say that CopilotKit's runtime delivers tool args in shapes that depend on the version. Args may arrive as a typed object, as an object with every number stringified, or as an object whose nested arrays are JSON strings.

Blind-spreading `props.parameters` into a component breaks silently when that wire format shifts. To avoid this, `web/src/viz/renderers.tsx` normalizes the structure and parses the args through coercing zod schemas before it mounts a component.